# Troubleshooting: no reply to an External Researcher Access Program application

**Symptom.** You applied to Anthropic's External Researcher Access Program, which grants free API credits for AI safety and alignment research that Anthropic considers high priority, and you have received no response.

**Check 1: Has an evaluation happened since you applied?** Anthropic reviews submissions once a month, on the first Monday. If that day has not come around since you submitted the form, your application is still waiting for review. Should the wait be a significant obstacle to your research timeline, you can purchase API credits in the interim and start working immediately.

**Check 2: Has the monthly evaluation already passed?** Approved applicants are notified promptly after the evaluation. If you have heard nothing, the application was not approved. Do not expect a rejection message or an explanation. Thousands of applications arrive each month, and to keep this free, high-volume program sustainable, Anthropic cannot respond individually to every applicant.

**Check 3: How old is your request?** The program was substantially revised in July 2024. If you contacted Anthropic before that revision, or if significant time has gone by since your first application, you are welcome to apply again. Use the new application form and include any updated information about your research: https://forms.gle/pZYC8f6qYqSKvRWn9

**Summary of outcomes**

- No first Monday has passed since you submitted: wait for the evaluation, or buy credits to begin now.
- The evaluation has passed and you were notified of approval: your application succeeded.
- The evaluation has passed and no notice followed: your application was not approved.
- Your contact predates July 2024 or is long out of date: submit a fresh application through the form.